# MCP Progressive Disclosure working group

The Progressive Disclosure working group belongs to the Model Context Protocol (MCP) community and explores how MCP primitives might be organized beyond flat lists. Tapan Chugh (GitHub `chughtapan`) and Sam Morrow (`SamMorrowDrums`) serve as its two leads. Its Discord channel is `#progressive-disclosure-wg`, and it operates under a charter like the other active groups.